**The `!fast` command in Claude Tag**

The `!fast` command turns on fast mode, which means faster output at a higher cost per token, for a Claude Tag thread in Slack. Send it inside the thread:

```text
@Claude !fast
```

Claude answers in the thread to confirm. Fast mode has a prerequisite: an Owner has to allow it for the organization before it is available. Claude Tag is offered on Team and Enterprise plans.